When an MCP server's prompts have many valid values, autocomplete may be worth adding; otherwise the server-capabilities reference of the `build-mcp-server` skill treats it as low priority. It applies to registered prompts or resource templates that take arguments. A TypeScript server wraps the argument inside the `argsSchema` passed to `registerPrompt`, as in this entry that suggests table names starting with the partial text:

```typescript
table: completable(z.string(), async (partial) => tables.filter(t => t.startsWith(partial))),
```

The MCP feature behind this is called completion.